**Does the action link only open for the customer I created it for?**

We generate Verification Portal links for user profiles through the Claude API. I assumed each link is locked to the intended person, so forwarding it would do nothing. Is that right?

**Answer:** No, opening the link is not limited to one person. The Create Action URL endpoint (`POST /v1/user_profiles/{user_profile_id}/action_urls`) returns a `UserProfileActionURL` object, and its `url` field is the link you give to the person who takes the action. Anyone who holds that URL can open it until the time in the object's `expires_at` field, an RFC 3339 date-time. A forwarded copy can therefore be opened during that period, so hand it to the person meant to take the action.